**Q: I'm new to this and would love not to hand-write the plumbing that tags each customer's Claude API requests. Can Claude Code do it for me?**

Yes. The Claude API skill that ships with Claude Code includes a `user-profiles` subcommand, which adds user profiles (per-customer IDs for attributing requests) to your code. Once your organization and credentials are ready, run `claude update`. Then open Claude Code in the repository that builds your requests and run:

```text
/claude-api user-profiles
```

Code edits come only after you approve its plan, and it asks permission before sending API requests to test them. Have an engineer review the result. The new code sends no IDs until you switch on the setting named in the subcommand's final report.